How does a developer signal that a tool belongs in sandbox scripts and not in the model's direct calls? In the Claude API, the answer is to name a code execution caller and leave out the direct one. Claude is then guided to invoke the tool only from code running in a `code_execution_20260120` or later sandbox. On the tool's definition, this is an `allowed_callers` array without `"direct"`:

```json
"allowed_callers": ["code_execution_20260120"]
```

The `caller` field on the response's `tool_use` block reports which caller made a given call.